**Q: Results from Shopify's Sidekick? What changed for merchants?**

Anthropic's Shopify case study reported two specific outcomes for Sidekick, the AI commerce assistant that Shopify built with Claude on Google Cloud. The first concerned data: complex analysis that once required technical training happened through natural conversation. Earlier, many merchants would have had to learn ShopifyQL, Shopify's query language, in depth to get the insights they needed. The second concerned new businesses: new entrepreneurs could achieve their first sales in days rather than weeks. The case study summarized these by saying that Sidekick had fundamentally changed how merchants run and scale their businesses.